**Q: One session under `claude remote-control` crashed and I'm away from my desk. Fixable from my phone?**

Yes, depending on your version and how you started the server. When a session served by `claude remote-control` (Remote Control's server mode in Claude Code) crashes, send it a message from a connected device, such as the Claude mobile app or a browser at claude.ai/code. Claude Code then serves that session again. This recovery requires Claude Code v2.1.238 or later.

Three startup flags change the outcome: `--spawn=session`, `--continue`, and `--session-id`. A server started with any of them exits instead, so a message from your phone won't revive the session, and you need to restart the server on the machine.